A regulatory affairs specialist is building a timeline for a new study and needs to know what order the remaining tasks should follow once the protocol sections are drafted.

The clinical-trial-protocol skill in Anthropic's anthropics/healthcare repository gives an ordered list in the example summary that closes Step 4, the operations and statistics step:

```
Next Steps:
  1. Proceed to Step 5 to concatenate all sections into final protocol
  2. Review complete protocol after Step 5
  3. Validate sample size calculation with biostatistician
  4. Submit to FDA for Pre-Submission meeting (if applicable)
  5. Submit to IRB for approval
```

Assembly comes first, since Step 4 leaves the sections in separate files. Review of the whole document and biostatistician validation follow. The FDA Pre-Submission meeting is conditional and belongs on the timeline only if applicable, while submission to the Institutional Review Board (IRB) comes last.